The Shopify plugin for Claude has five tools for working with a store's products, and it also includes an image tool. The product tools in its Claude marketplace listing are:

```
search_products
get-product
create-product
update-product
bulk-update-product-status
```

The image tool is `upload-image`. Among these six names, only `search_products` is written with an underscore; the rest use hyphens.